**Q: Before we strip the environment key out of our sandbox images, what do we need to upgrade?**

Check the worker inside the sandbox. For Claude Managed Agents (beta), a worker can run on the work item's secret alone (the per-session credential passed as `ANTHROPIC_WORK_SECRET`) from these versions onward:

| Worker | Minimum version |
| --- | --- |
| Python SDK | 1.5.0 |
| TypeScript SDK | 0.125.0 |
| Go SDK | 1.72.0 |
| `ant` CLI | 1.32.0 |
| `ant` CLI, to use memory stores | 1.33.0 |

An older worker without the key runs no tool calls and exits with an error that names the environment key. Upgrade the worker in that case. The key gives access to every session in the environment and should stay out of the sandbox.